**.NET project, already references `Anthropic`. What should I watch for when adding Amazon Bedrock support?**

Start with the package for Bedrock's `bedrock-runtime` endpoint:

```bash
dotnet add package Anthropic.Bedrock --version 0.14.1
```

This keeps the C# SDK on the last major version before API version `2026-10-21`, which Claude models numbered 4.6 or lower don't support on Bedrock. Three things need attention:

- Keep your existing `Anthropic` package below version 13.
- Set the `AWS_REGION` environment variable. Version 0.14.1 can't use the region from your AWS configuration file.
- Add AWS's Bedrock client if you want to run Anthropic's example that lists available models:

```bash
dotnet add package AWSSDK.Bedrock
```